Before committing her staff's time, an engineering director at an online retailer wants two things: a finished example of Anthropic's On-Call Kit applied to something other than a build pipeline, and a rough sense of how many human hours that example took.

Both are in the repository under `examples/run1-webshop/`. The README describes it as a complete fictional non-CI run. It includes the filled policy file, so she can see what a completed one looks like; in the kit, policy means thresholds, routing and severity, kept in `ONCALL.md`. The README puts the run at about 2 hours of total human time.

The run is fictional, so that figure describes the example and is not a measurement from a real team. It exists because the kit itself is written around a CI on-call, while nothing binds it to CI.